How full the context gets before Claude Code compacts it is called the auto-compact window, and it can be given as a token count of at least `100000`. The environment variable that takes the count is `CLAUDE_CODE_AUTO_COMPACT_WINDOW`. The short form with a suffix, for example `200k`, works only from Claude Code v2.1.304 onward. On such a version, a `settings.json` file can contain:

```json
{
  "env": {
    "CLAUDE_CODE_AUTO_COMPACT_WINDOW": "200k"
  }
}
```